A real estate analytics firm has an agent that hands listings to two helpers named in its configuration. The developer now wants it to process a large batch in the background and to create its own helpers as needed, but no amount of prompting makes that happen. The configuration says `"type": "coordinator"`.

That type is the limit. The Claude Managed Agents API (beta) accepts two values for `multiagent.type`: `coordinator` and `multiagent_20261001`. Under either one, an agent can delegate to subagents that the developer lists and can consult an advisor model for guidance.

A `coordinator` agent lacks two abilities. It can't start workflow runs, where a workflow is a program that runs many agents in the background and combines their results. It also can't define subagents itself. Both need `multiagent_20261001`, so the developer should update the agent to that type. On Amazon Bedrock, only `coordinator` is accepted and advisor models are unavailable.